Each site's icon began appearing beside web search results and sources in third-party (3P) deployments of Claude Desktop on 2026-12-29, with v20.10192.0. To fetch an icon, the app used the site's main domain and got it from Google. Removing the icons meant using `disableNonessentialServices`, which took connectors' widgets and other services away at the same time.